**As I understand it, the Qodo plugin for Claude Code only steps in after a pull request is open, to deal with review comments. Have I got that right?**

That covers only half of it. The Qodo plugin connects to Qodo's AI-powered code quality platform for two purposes. The first comes early: it retrieves relevant coding rules before code is written or refactored. The second is the one you describe, resolving pull request (PR) review feedback, which it does without the user having to leave the agent session. According to the plugin's listing in the Claude plugin marketplace, Qodo enforces an organization's coding standards consistently across the entire development lifecycle.